**Process Street on the Claude marketplace**

Process Street has a listing on the Claude marketplace at claude.com, found at claude.com/marketplace/plugins/process-street. The listing carries the tagline "Explore and update your Process Street data" and shows an "Add to Claude" link, so the integration can be added to Claude. Beneath the tagline, the page gives a short description of what the integration does and a list of its tools.